A data analyst named Camille has a fresh laptop and an afternoon to try an example in which one model plans subtasks and other model calls complete them. She wants to know what to set up first.

The example is the Claude Cookbook recipe on the orchestrator-workers pattern, published December 19, 2024. It requires Python 3.9 or higher, the Anthropic Python SDK, and an Anthropic API key stored in an environment variable. Once her Python version is confirmed, two shell commands cover the rest:

```bash
pip install anthropic
export ANTHROPIC_API_KEY='your-key'
```

Camille replaces `your-key` with her own key. The recipe also expects a basic understanding of prompt engineering and familiarity with Python classes and type hints.